Safety Cases API availability comes down to one API, three platforms and one status. The API, which belongs to Anthropic's Compliance API and lets tools list, read and respond to Safety Cases over HTTP, supports the Messages API for all models. Its platforms are the Claude API, Claude Platform on AWS, and Claude Models on Google Cloud (Anthropic managed). On each of them, and on every model, the status is beta.